# Timing and conflict: when two changes overlap in the Claude Tag API

Several scripts can act on the same Slack channel through the Claude Tag API (beta, Claude Enterprise organizations only). What the API reports depends on when the other change happens relative to your request.

Suppose script A reads a channel, prepares an update and sends it. If script B's change finishes in the gap between A's read and A's write, A receives no `409`. That status is therefore not a signal that an earlier read has gone stale. A `409` with no error code appears when something else changed or removed the resource while A's request was running. A then reads the resource again and resends only if the change is still needed. When the `409` carries a code in `error.details.error_code`, A looks the code up instead.

A `409` normally leaves nothing behind: none of the requested changes were made. There are two exceptions.

- A channel setup request might have set the channel up. It announces this by returning `slack_channel_set_up_settings_conflict`.
- A change to the reply mode might have taken effect on a channel shared across workspaces of a Slack Enterprise Grid. Reading the channel shows its state.

Other failures follow different retry rules. After a `429`, A waits the number of seconds in the `retry-after` header and resends. After a `500` or `503`, A resends the request unchanged with exponential backoff and a limited number of attempts, unless the request creates a Claude Tag Bundle or is for a Bundle's repositories or plugins. A `503` also reveals less than a `409` does. On a setup request it has no error code and doesn't say whether the setup was stored, so the channel might already be set up.